**Q: For debugging, I want to pause my Ruby agent after each exchange and inspect the history. Will the latest turn be in there yet?**

It will. The Ruby SDK's tool runner, a beta helper for the Claude API, offers `next_message` for step-by-step control. Each call advances the loop by one turn, and that turn's assistant message and tool result are already appended when the call returns.

```ruby
runner = client.beta.messages.tool_runner(
  model: Anthropic::Model::CLAUDE_OPUS_5_6,
  max_tokens: 1024,
  max_iterations: 10,
  tools: [GetWeather.new],
  messages: [{role: "user", content: "What's the weather in San Francisco?"}]
)

message = runner.next_message
puts message.content
puts runner.params[:messages] # includes the turn that just ran
```

`GetWeather` is your tool class, and the model is Claude Opus 5.6. Call `runner.run_until_finished` to complete the remaining turns.